**Q: I've built a few dashboards with Claude from raw CSVs. This time I have background documents too, like notes on our board presentation. How do I get those into the conversation?**

The Claude app gives you two tools for this. Enabling the Google Drive integration provides Claude with more information beyond the raw data files you want analyzed. Clicking the (+) button in the chat bar lets you browse files containing additional information you may want to include. In Claude Academy's "Visualize program data" use case, the example pairs a spreadsheet called "Program Data and Metrics 2024" with a document called "Board Presentation Context and Audience Notes." These extras supplement the raw data rather than replace it, so upload the XLSX or CSV file as well.